**`workspaces.create()` and `workspaces.members.add()` (Claude Admin API, Python)**

`client.beta.organization.workspaces.create()` makes a new workspace in an Anthropic organization from a `name` and returns an object with an `id`. `workspaces.members.add()` then puts a user in that workspace: it takes the workspace ID first, followed by `user_id` and `workspace_role`.

```python
ws = client.beta.organization.workspaces.create(name="Production")
client.beta.organization.workspaces.members.add(
    ws.id, user_id="user_...", workspace_role="workspace_developer"
)
```

Python SDK releases from August 26, 2026 on include both methods.